**What actually makes an email count as verified when someone uses sign in with Claude?**

It depends on how the person signed in to Claude. Provided you requested the `email` scope, a sign-in's ID token has `email_verified` set to `true` for three methods:

1. Google, when Google reports that the address is verified.
2. Single sign-on (SSO) through the person's organization, when the address belongs to one of that organization's verified domains.
3. A sign-in link or code that Anthropic emailed to the address and the person then used to sign in.

The claim is never `false`. If it's missing from a sign-in's ID token, handle the address as unverified. Signing in with Claude is in beta, so these details can change.